**Double-price fast mode for Opus 5.6 on Google Cloud's Agent Platform**

A setting that did nothing with Opus 5.5 on Google Cloud's Agent Platform started to double the price in Claude Code 2.1.354 (December 21, 2026). In the `global`, `us` and `eu` regions it ran Opus 5.6 in fast mode, with no notice when using `-p`. The setting is `"fastMode": true` in `--settings`. Fast mode for Opus 5.6 was new in that release on Agent Platform (Vertex) and Claude Models on Google Cloud (Anthropic managed). In the terminal on Agent Platform, switching to Opus 5.6 where it can run fast became the behavior of `/fast`.